# Four signals to monitor in the first week on Claude Opus 5.6

An application can change after a migration even though every Messages API request succeeds. These four measurements help a team that is leaving Claude Opus 4.6 see the changes.

**Tokens per request.** Expect movement upward. Against Claude Opus 4.6, 4.5 and 4.1, identical text can take up to about 35 percent more tokens on Claude Opus 5.6, and a full-resolution image can use about three times as many. Chart image requests separately. Where the finer detail goes unused, downsample before sending.

**Estimate versus actual count.** A client-side estimator tuned to the older tokenizer may now read low. Compare it with token counting. Then widen the three values that depend on token counts:

- `max_tokens` (java, php: `maxTokens`; csharp, go: `MaxTokens`)
- compaction triggers, if you use the compaction beta
- cost estimates

**Client timeouts.** Claude Opus 5.6 holds each thinking summary, the readable digest of its reasoning, until the reasoning is complete. A client that waits for text needs a longer timeout, and so does LiteLLM. If your interface streamed summaries as a sign of activity, show progress by another means or move to thinking titles (beta).

**Traffic against limits.** On the Claude API, Claude Opus 5.6 and Claude Opus 5.5 share rate limits, and any custom limits are shared as well, so plot the two models together. The ramp limit belongs to Claude Opus 5.6 alone, which is the reason to shift heavy traffic gradually. Priority Tier is not supported on Claude Opus 5.6. An organization with a commitment has to plan this capacity separately.